# Troubleshooting: PR Steward starts, or doesn't, when you didn't expect it

PR Steward is the agent that pushes fixes to GitHub pull requests that you open. Your personal settings for it are under **PR Steward** in **Settings > Code** on claude.ai.

## It began starting by itself after I selected Customize

**Customize** changes two things. It lets you choose what PR Steward works on, and it hands the decision about when to start to each repository's own setting. If **Off** or **Only when tagged** was selected before, that limit no longer applies, and PR Steward can start without a label or comment.

## The page says Act on its own, but it didn't start

Check whether you ever chose an option. The settings page displays **Act on its own** as selected for someone who hasn't picked one, yet PR Steward follows each repository's setting until a choice is made. Choose **Act on its own** yourself to have it start on each eligible pull request.

## I changed a setting and my open pull request behaves as before

PR Steward reads your settings at the moment it starts on a pull request. A change applies to later starts.

## It started on my draft

Look at the **Include your draft PRs** toggle, available under **Customize** and on until you turn it off. While it's on, PR Steward works on your drafts in two situations: in repositories that an Owner set to include drafts, and in a repository that an Owner set to **Manual** when someone asks for it on the draft. Turning the toggle off prevents a start on your drafts in both situations. To stop PR Steward on the draft it is already watching, remove the `claude-pr-steward-watching` label or comment `@claude stop`.